**List Session Threads (Amazon Bedrock)** is an endpoint of the Claude API's beta Managed Agents API as offered on Amazon Bedrock. It is a GET request whose path contains the ID of a session, and it returns the threads that belong to that one session.

```
GET /anthropic/v1/sessions/{session_id}/threads
```

The threads come back in a `data` array, and the results can be paged. On Bedrock the path is appended to the regional host `https://bedrock.$AWS_REGION.amazonaws.com`, where `$AWS_REGION` is the AWS region being called.